When a witness can establish the fact a case turns on, called the pivot fact, that fact should sit at the center of the deposition outline. Finding this out requires asking why the deposition is being taken and tying the answer to the case theory, alongside the basics of name, role and relationship to the case. Anthropic's litigation-legal plugin, in the claude-for-legal repository, puts these questions in Step 1 of its `deposition-prep` skill.